A Model Context Protocol (MCP) client whose request was rejected over an undeclared client capability can find out what the server needed by reading `error.data.requiredCapabilities`, a value of type `ClientCapabilities`:

```json
{"jsonrpc": "2.0", "id": 1, "error": {"code": -32021, "message": "Server requires the elicitation capability for this request", "data": {"requiredCapabilities": {"elicitation": {}}}}}
```

Here the needed capability is `elicitation`. Servers cannot omit this structured `data`, because MCP specification version 2026-07-28 makes it a mandatory part of every `MissingRequiredClientCapabilityError`.